**Launching a run that needs over an hour**

An eval of a Claude-powered app that takes around 70 minutes has two needs in a `/claude-api hillclimb` conversation: it must not block the chat, and it must outlast the 30-minute point at which a background command with no time limit set may be stopped. Both are met in one tool call that runs the eval command itself. Backgrounding comes from `run_in_background: true`, and duration comes from a `timeout` long enough for the full run, normally no more than 7200000 ms. The tool for that call is `Bash`.